A hotel chain's buyer has one signed-ready contract for a chatbot, but suspects the company selling it did not build the underlying AI. The stacked-vendor accountability check in the vendor-ai-review skill, from the ai-governance-legal plugin in Anthropic's claude-for-legal repository, sorts vendors into three kinds. One is the model provider itself, such as Anthropic, OpenAI, Google or Meta. Another is a deployer of someone else's model, such as a SaaS wrapper of Claude, ChatGPT or Gemini. The third is a reseller of infrastructure-hosted foundation models: Anthropic-on-Bedrock, Claude-on-Vertex or OpenAI-on-Azure. For deployers and resellers, two vendors' terms are in play, the contract under review and the upstream model provider's terms. If the chatbot seller is a deployer, the buyer needs both, because the skill's instruction is: "Do not review the two contracts in isolation."